# Worked example: splitting one request across three Claude Code features

A team lead writes down what she wants from Claude Code in a shared repository:

1. Claude should know the test command and the folder layout.
2. Answers should open with a one-line summary.
3. Files must be formatted after every edit.

Her first draft puts all three in a custom output style, a Markdown file of instructions that sets Claude's role, tone, and response format for a session. Only the second item belongs there. Claude Code's customization features can be used together, so each item goes to the feature built for it.

**Item 1 goes in CLAUDE.md.** Commands, conventions, and structure are facts about the codebase, which is what CLAUDE.md holds. It stays loaded under any style, so a teammate who switches to the built-in Concise style loses none of it.

**Item 2 goes in the output style**, saved as `.claude/output-styles/summary.md`:

```markdown
---
name: Summary first
description: Open each answer with a one-line summary
keep-coding-instructions: true
---

Begin every response with a single sentence that states the outcome.
```

Teammates who run `/config` see "Summary first" and its description in the picker. Without the `name` field, the style would be named after its file instead.

**Item 3 goes in a hook.** The word "must" decides it. A style that says "always format after editing" relies on Claude following the instruction. A hook is run by Claude Code itself at a lifecycle event, so formatting happens every time. The same reasoning would apply to blocking a command.

The result is CLAUDE.md for what Claude knows, a style for how it responds, and a hook for what has to be guaranteed.